Claude Enterprise is Anthropic's offering for giving every employee of an organization secure access to Chat, Claude Cowork, Claude Code, and the company's connectors. Its identity and access controls consist of single sign-on (SSO) and domain capture, directory sync (SCIM) and JIT (just-in-time) provisioning, and role-based access control. Anthropic lists these among the features that it built for organizations with real compliance obligations.